A sales director returns from a week of travel to a crowded inbox, several replies owed and two meetings that need moving. His company has a Claude Enterprise account, and he wonders how much of this he can hand off.

The write tools in Claude's Microsoft 365 connector cover this work. With them turned on, Claude can draft, send and organize email, manage events on the user's calendar, and change mailbox settings. The director could ask Claude to draft and send the overdue replies, organize the remaining messages and adjust the two calendar events. These actions depend on write tools, the connector's tools for taking action rather than only reading and searching. They are for Team and Enterprise accounts and need two approvals first: consent from a Microsoft Entra administrator to the updated permission set, and an admin turning them on for the organization.